Attaching a resource to a Managed Agents session and listing the session's resources share one path, `/v1/sessions/{session_id}/resources`, and differ by HTTP verb. In the beta namespace of the Anthropic TypeScript SDK, the GET request comes back as `BetaManagedAgentsSessionResourcesPageCursor` and is made by `client.beta.sessions.resources.list`. The POST request comes back as `BetaManagedAgentsFileResource`. A developer looking for a `create` method for the POST will not find one here, because it is called `client.beta.sessions.resources.add`.

```
client.beta.sessions.resources.list(sessionID, { ...params })  // GET
client.beta.sessions.resources.add(sessionID, { ...params })   // POST
```